Rotation day arrives at a car rental company: the fleet system issued a fresh token, and the developer must pass it to a Claude Managed Agents setup managed in Terraform. The Anthropic Terraform provider (beta, with breaking changes expected) takes secrets through write-only arguments, recognizable by names that end in `_wo`. They need Terraform 1.11 or later.

The value comes from a variable declared as ephemeral:

```hcl
variable "fleet_token" {
  type      = string
  ephemeral = true
}
```

On the resource, the developer assigns `var.fleet_token` to the `_wo` argument and sets the matching `_wo_version` argument. The exact names appear on that resource's Terraform Registry page.

The version argument is what triggers sending a new secret. To rotate, the developer supplies the fresh token through the variable, changes `_wo_version` to a different value, reviews the plan and applies.